# Keep computer awake and Run on startup

**Keep computer awake** and **Run on startup** are two toggles under **Settings > Desktop app** in Claude Desktop on third-party (3P). The first stops the device from sleeping when idle while the app is open, although shutting a laptop's lid still puts it to sleep. The second opens the app when the user logs in to the device. They matter for scheduled tasks (prompts saved with a schedule), which run locally and need an awake device with the app open. Deployments that run every session on a server, and none on the device, are the exception: that server keeps and runs the tasks.